# Design note: which scope owns which setting on Claude Platform on AWS

Claude Platform on AWS, the Anthropic-operated Claude platform accessed through an AWS account, applies settings at three scopes: organization, workspace, and request.

## Organization

HIPAA readiness is organization-wide. Having it in a different Anthropic organization doesn't extend it to this one, and once it is enabled no administrator can switch it off. It also interacts with Zero Data Retention (ZDR). An organization with a ZDR arrangement that wants HIPAA readiness has to create a separate organization in another AWS account, and that new organization needs an active private offer as well.

Membership is handled in AWS IAM, since parts of the Admin API are unavailable on this platform.

## Workspace

Users can't be added to or removed from individual workspaces. AWS IAM policies control access by naming the workspace ARN, which has this format:

```text
arn:aws:aws-external-anthropic:{region}:{account-id}:workspace/{workspace-id}
```

Each workspace is bound to one AWS region. The binding determines the gateway endpoint and the scope of AWS-side resources (IAM, CloudTrail, billing). It leaves the location of model inference unpinned. Inference geography, meaning US or Global, has its own workspace-level controls, `allowed_inference_geos` and `default_inference_geo`.

## Request

On Claude 4.6 and later models, a request can set its geography with `inference_geo`. When the parameter is omitted, the platform falls back in this order:

1. The workspace's `default_inference_geo` applies if one is configured.
2. The value `global` applies otherwise.

A workspace in `us-west-2` with no default therefore sends requests that omit `inference_geo` to the Global geography.